An identity administrator is tidying the agency's identity provider and spots the application entry created for Claude for Government Web. The web app is retired, so the entry looks safe to remove.

It may still be in use. Before deleting it, she should open the Identity and access page in Claude for Government and look at the **Single sign-on** card. If the card's **Redirect URI / ACS URL** appears in that identity provider application, Claude for Government signs people in through it. In that case, deleting the application stops single sign-on for everyone. Trimming its membership carries a similar risk, since removing users from the application can stop single sign-on for those users.